**I switched Claude Fable 5.2 to `thinking.display: "summarized"` to see its reasoning. Do I lose the progress notes it writes mid-task?**

You keep them. On Claude Fable 5.2, `"summarized"` returns the progress updates, which are the model's notes between tool calls about findings and next steps, together with summarized reasoning. The alternative value, `"updates"`, gives you a short summary of each update; it is in beta and needs the `thinking-display-updates-2026-08-18` header. Pick `"summarized"` when you want reasoning alongside the updates. Whichever you choose, the content comes in `thinking` blocks, so your interface must render the non-empty `thinking` blocks that sit between tool calls. A renderer limited to `text` blocks shows none of it.